**Worked example: reading PayPal and Stripe files in the tax-season-organizer skill**

A business owner uses the tax-season-organizer skill from Anthropic's small-business plugin to prepare a year-end list of contractor payments. The PayPal and Stripe connectors are unavailable, so Claude follows the skill's CSV fallback, the procedure for working from exported files instead of live connections.

Claude first gives the owner the export paths. PayPal's transaction history comes from Activity → Download → CSV, and Stripe's payout report comes from Dashboard → Payouts → Export. The owner uploads both files, along with a profit and loss report (P&L) exported from the ledger.

Claude then checks each file's headers against the columns the skill lists, bearing in mind that names vary by export:

```
P&L:    Description, Amount, Type
PayPal: Name, Type, Amount, Date, Transaction ID
Stripe: Description, Amount, Created date, Status
```

In the P&L, the `Type` column holds Income or Expense.

Suppose the P&L and the PayPal file both match. Claude can read the P&L lines by `Type` and `Amount`, and it finds names and sums in PayPal's `Name` and `Amount` columns.

Now suppose the Stripe file's headers do not match `Description`, `Amount`, `Created date` and `Status`. For that case the skill gives a specific instruction: Claude asks the owner to identify two columns, the one holding the payee name and the one holding the amount. With those pointed out, Claude continues reading the file.